**I keep pasting our brand rules into every Claude chat when I draft marketing emails. Is there a way to package that up?**

Yes, with a custom skill. In the Claude apps, custom skills are the ones you create yourself for specialized workflows, and generating emails and applying brand guidelines are typical uses, as is integrating with your issue tracker.

Each skill has a `SKILL.md` file that defines when it should activate and which instructions Claude follows. Once it's turned on, Claude loads it when your request matches its description, or you can type `/` in the message box and pick it. Skills need **Code execution and file creation** to be on.